**Q: Claude API tool definitions: which optional properties conflict with each other?**

Two pairings are disallowed. Otherwise you can combine whichever properties the tool type supports.

First, `defer_loading: true` and `cache_control` can't appear on the same tool. `defer_loading` keeps a tool out of the initial system prompt until tool search loads it, and `cache_control` marks a prompt-cache breakpoint. Move the breakpoint to a tool that isn't deferred.

Second, a user-defined tool with `strict: true` can't list a code execution caller (`"code_execution_20260120"` or `"code_execution_20260521"`) in `allowed_callers`, the array that restricts who may call it. For that tool, choose between strict tool use and being callable from code in the sandbox.

Separately, some tool types lack certain properties altogether. The wait tool, for instance, accepts only `cache_control`.